Marcus, a sales trainer, prepares slides on an iPad during train rides and on an old office PC that has PowerPoint 2019. He can't get Claude working inside PowerPoint on either one and suspects his account.

Both setups are unsupported. The Claude for PowerPoint add-in does not run on PowerPoint 2016 or 2019 under a perpetual or volume license, on PowerPoint on iPad, on PowerPoint on Android, or on older Microsoft 365 PowerPoint builds below the SharedRuntime threshold.

Marcus needs to move to a supported version. These are PowerPoint on the web, PowerPoint on Windows with a Microsoft 365 subscription at build 16.0.13127.20296 or later, and PowerPoint on Mac at version 16.46 or later. The Mac option also requires macOS 13.3 or later. The add-in itself is generally available on Pro, Max, Team, and Enterprise plans.